Thirty minutes was the time frame advertised for taking a feedback app from nothing to deployment, live, at one Code with Claude session. The planned app was to span five roles and cover the full software lifecycle, and people attending were offered the chance to try it out once the session reached its end. The session that made this pitch was titled "Building with Claude on Google Cloud."